**Troubleshooting: Claude sees only "Error executing tool find_available_rooms"**

*Applies to MCP servers written with version 2 of the MCP Python SDK. The example is the room-booking server from the Claude Academy course on building an MCP server.*

**Symptom.** The booking API stops responding, and the tool call fails with this text and nothing else:

```plaintext
Error executing tool find_available_rooms
```

**Cause.** Your `if` checks inspect a response from the API. When the API doesn't answer, no response exists, so those checks have nothing to look at. The library that makes the call raises its own exception instead. That exception isn't a `ToolError`, the SDK's exception class for sending an error message to Claude, so Claude receives no explanation of the failure.

**Find the exception.** Look in your MCP server's log. The SDK writes any exception that your tool doesn't catch to that log, so you can track down the cause there.

**Fix.** Wrap the API call in a `try` block, catch the library's exception, and raise a `ToolError` in its place:

```python
from mcp.server.mcpserver.exceptions import ToolError

# Inside find_available_rooms:
try:
    rooms = await api.get("/rooms")  # call the booking API
except httpx2.RequestError:  # no response arrived
    raise ToolError(
        "The booking API isn't responding. "
        "Tell the staff member to try again later."
    )
```

Here `api` is the tool's connection to the booking API, and `httpx2` is the library that provides it. The `except` clause names `httpx2.RequestError` to cover the case where no response arrived. After the change, the failed call carries your message, so Claude has both the cause and an instruction to pass on to the staff member.